**Can an admin override users' saved approvals?**

*Some of our users clicked Allow for all tasks on plugin tools in Claude Desktop on 3P. Am I stuck with their choice now?*

No, administrator settings take precedence. **Allow for all tasks** is an approval saved on a user's device that lets Claude use a plugin MCP server's tool without asking. Two ways to override it:

- Set `"ask"` or `"blocked"` on the tool, and Claude doesn't use the approval.
- Set `mcpPersistentAlwaysAllowEnabled` to `false`. The prompt then stops offering **Allow for all tasks**, and Claude doesn't use saved approvals.

Neither setting deletes the approvals. Claude uses each one again after you lift the setting.